**Claude generated a bunch of files for me in my personal chats. My company has file creation disabled. Does that matter when I migrate?**

It does. If your Team or Enterprise organization has code execution and file creation turned off, the files Claude created in your chats still move with the migration, but you won't be able to open them there. Download them from your personal Claude account before you migrate. Waiting until afterward doesn't work, since the personal account closes when the move finishes (a few weeks later for Apple App Store subscriptions) and can't be opened again.